**Q: My Claude Code hook fires when Claude stops, and it currently opens the transcript file to find the last thing Claude said. Is there a simpler way to get that text?**

There is, as of Claude Code 2.1.47. That release added a field named `last_assistant_message` to the inputs of two hook events, Stop and SubagentStop. The field holds the text of the final assistant response, so a hook attached to either event can read it directly from its input. Parsing transcript files to recover that response is no longer necessary for those hooks.